**Worked example: a QuickBooks user asks what to promote**

Suppose a shop owner with QuickBooks connected asks Claude, "What should I promote this month?" That question is one of the triggers for the content-strategy skill in Anthropic's Small Business plugin, along with asking what to post, asking what's selling, or wanting a content plan.

Because the data comes from QuickBooks, Claude begins with a pre-flight check and calls `company-info` to see whether `Industry` is populated. Here the value is "Unknown", so Claude asks: "I need your business category to pull the right seasonality benchmarks. What industry are you in?" The owner answers retail, and Claude saves that through `quickbooks-profile-info-update`. A PayPal or Square user would have skipped this step, as neither requires profile setup.

Two questions come next. The first is "How do you want me to measure 'top performers'?", and the choices are total revenue, profit margin, sales velocity (how fast items are selling) or a combination. This owner picks sales velocity. The second is "Do you have seasonality patterns in mind?" The owner has none, so Claude replies, "I'll use industry benchmarks for your category."

Claude then fetches invoice line items with `profit_loss_quickbooks_account`. The skill warns that the response's `totalExpenses` reports 0 against real rows, so Claude reads the rows or `monthlyBreakdown` and never the summary fields.

Once the 30-day brief is written, it goes to the owner. Only after approval does it feed into `social-content-engine`, the skill that handles asset generation.